**Which cap governs your app, and how high it can go**

A customer in Claude Platform OAuth linked billing (beta) can have a default cap covering every linked platform and a separate cap for your app alone. The separate one takes the default's place. Raising a cap has a limit before your app goes live, because $50 USD is then the maximum. A customer refused at $50 USD stays refused until a new month starts in UTC. The per-app cap is on your app's page under **Linked platforms** in the Claude Console, and the Claude API refusal is `402 linked_organization_spend_limit_reached`.